A homebrewing supply shop runs an advice bot in Python that resends the same thick recipe manual with every customer question. Its developer wants to stop paying full price for that repeated text and needs to know where the setting belongs in the call.

Prompt caching in the Claude API is controlled by `cache_control`, which has two possible homes. As a top-level argument of `client.messages.create`, it gives automatic caching, the recommended approach. As a key inside one content block, it gives manual caching. The basic value, `{"type": "ephemeral"}`, is the same in both positions.

```python
# Automatic: argument of the call
client.messages.create(
    model="claude-opus-5-6",
    max_tokens=16000,
    cache_control={"type": "ephemeral"},
    system=recipe_manual,
    messages=[{"role": "user", "content": "Why is my stout flat?"}],
)

# Manual: key of a block
client.messages.create(
    model="claude-opus-5-6",
    max_tokens=16000,
    system=[{"type": "text", "text": recipe_manual,
             "cache_control": {"type": "ephemeral"}}],
    messages=[{"role": "user", "content": "Why is my stout flat?"}],
)
```